**Checklist after a search result smuggled in instructions?**

*Terse version please. Claude agent, tool loop.*

1. Keep the `tool_result` block, because its `tool_use` needs one. Replace the content with a short note, such as "Content removed."
2. If a compaction block holds the injected text, delete it and start from your own summary.
3. Delete every `thinking` and `redacted_thinking` block after the result. They can repeat the text, and you can't read or edit them. `prefix_mismatch_behavior: "drop_block"` is not enough, since it leaves them in the stored history.
4. Check the tool calls made since the injected result, and undo what you need to.